The week's biggest cash commitment, in the view of Anthropic's business-pulse skill, is the next payroll run. For that reason the report it assembles for a small business owner states when the run falls and how much it is expected to cost. These two figures depend on a connected Gusto account, where Claude reads them with `list_payrolls` / `list_pay_periods`. The skill is part of the Small Business plugin in the anthropics/knowledge-work-plugins repository.